**How do I track approval for someone applying straight to Anthropic?**

*New here! A customer on our platform submitted their own application to Anthropic for Enterprise Frontier Safeguards (EFS). I keep seeing nothing in `programs.efs`. Do I need to mark them as eligible to get things moving?*

You don't mark this customer. Someone who applies to Anthropic directly has no eligibility mark, and their `programs.efs` status can be empty until Anthropic approves them.

Only one check applies on your side: retrieve the individual user profile through the Claude API without any beta whose name starts with `user-profiles-`, because some of those betas leave out `programs`. If the status is still empty after that read, ask the customer where their application stands.